**`connector_file_download_count` and `connector_file_upload_count`: what counts**

`connector_file_download_count` is the number of a user's completed connector file downloads into any product, and `connector_file_upload_count` is the number of completed connector file uploads from any product. Both are returned by `GET /v1/organizations/analytics/users` (Claude Enterprise plan, `read:analytics` scope). File content that a connector takes or returns inside a tool call does not count, which leaves out the Google Drive, Gmail and Microsoft 365 connectors. A transfer on a day when the user had no other activity is not reported.